**Legacy artifacts and their sharing buttons**

A legacy artifact is a Claude artifact made in a chat that uses its own sharing controls. Where other artifacts show "Share," a legacy artifact shows a different option depending on the plan. Free, Pro, Max, and Ultra plans show "Publish." Team and Enterprise plans show "Share & copy link." Legacy artifacts also follow their own rules about who can open them, so the steps for newer artifacts don't apply.